**Checklist for covering every beta block variant in C#**

A handler meant to cover every block in a beta Claude API response has 18 cases, which can be counted by name ending. Eight end in `ToolResult`: `WebSearchToolResult`, `WebFetchToolResult`, `AdvisorToolResult`, `CodeExecutionToolResult`, `BashCodeExecutionToolResult`, `TextEditorCodeExecutionToolResult`, `ToolSearchToolResult` and `McpToolResult`. Three end in `ToolUse`: `ToolUse`, `ServerToolUse` and `McpToolUse`. Two end in `Thinking`: `Thinking` and `RedactedThinking`. The remaining five are `Text`, `McpToolListing`, `ContainerUpload`, `Compaction` and `Fallback`. In the Anthropic C# SDK, each one has a matching `BetaContentBlock.TryPick*` method.

```csharp
block.TryPickCompaction(out BetaCompactionBlock? compaction)
```